**Why an attached Plugin file may go unread**

A file attached under the part name `files` is ignored when a new Plugin version is uploaded through the Claude API's Plugins API, which serves only Claude Enterprise organizations (not Claude Console ones, or those with HIPAA readiness enabled). The Create Plugin Version endpoint takes a `multipart/form-data` body with one part per file, where the filename is the file's path within the Plugin, or a single `.zip` or `.plugin` archive. Every such part must be called `files[]`:

```bash
-F 'files[]=@/path/to/file'
-F 'files[]=@SKILL.md;filename=skills/review-pr/SKILL.md'
```